`YUVRawDataI420` represents one raw video frame in the Zoom Windows Meeting SDK, as shown in the Zoom plugin's raw video capture guide. `GetStreamWidth()` and `GetStreamHeight()` give its dimensions, and `GetRotation()` gives its rotation of 0, 90, 180 or 270 degrees. The image data is split into three planes, Y for brightness and U and V for color, reached through `GetYBuffer()`, `GetUBuffer()` and `GetVBuffer()`.

```cpp
int width = data->GetStreamWidth();
int height = data->GetStreamHeight();
int rotation = data->GetRotation();
```